"I sent one request and never got the tee times," reports a developer building a golf course reservation bot on the Claude Messages API. She defined a `find_tee_times` function in the request's `tools`, asked about Saturday morning, and received a response holding a block of type `tool_use` with the function's name and an `input` object.

Nothing is broken. With a custom tool (one you define yourself), the Messages API round trip spans more than one request. The `tool_use` block is Claude asking for the call. Her code reads the `name` and `input`, runs the reservation lookup, and then makes the next request, carrying the outcome as `tool_result` blocks. Claude only sees the tee times once that follow-up request delivers them. Custom tools are available on every Claude model through the Messages API, so this pattern stays the same if she changes models.